**The encryption key couldn't be added.** is the failure message on Claude Enterprise after you click **Add** for a customer-managed encryption key (CMEK), such as a Google Cloud KMS key. When it appears, find the cause and retry. The check behind it can take up to 30 seconds. A successful check shows **Encryption key configured.** instead, at which point you click **Done**. The key then protects data written from then on, and adding it can't be undone.